**Q: What line items should I expect on our bills after enabling Enterprise Frontier Safeguards? And why might network transfer show up?**

From Anthropic, there is no charge for Enterprise Frontier Safeguards (EFS) itself. The costs come from your cloud provider, which on Claude Platform on AWS bills for the resources EFS uses:

- storage
- reads
- writes
- key operations
- network transfer, where it applies

Network transfer can appear because of where the access originates. Anthropic reads from and writes to your bucket from its own regions, and that can affect what you pay for transfer. Factor this in when choosing regions. EFS is in beta.